**Q: What are `anthropic-storage-broker-` and `anthropic-review-broker-`? I keep seeing those names while setting up EFS storage on S3.**

They're name prefixes of IAM roles in Anthropic's AWS account. For Enterprise Frontier Safeguards (EFS, in beta) customer-owned storage on Amazon S3, roles with those prefixes make two calls: `sts:AssumeRole` and `sts:SetSourceIdentity`. The calls go only to your setup's roles, in the AWS account that holds your bucket, and the setup files (CloudFormation or Terraform) allow Anthropic's callers nothing else. Anthropic's work in Amazon S3 and AWS KMS then runs as your setup's roles, which are principals in your own AWS account.